**Five minutes of silence, or a plain Enter, cancels a Claude Code ultrareview**

Walking away from the terminal for 5 minutes while Claude Code waits for a trust decision ends the run with `No answer in time.` and then `Error: Workspace not trusted`. Pressing Enter or typing `n` ends it with `Ultrareview did not start: <folder> is not trusted`. Both outcomes return exit code 1 with no review begun, and both come from the `Trust <folder>? [y/N]` prompt of `claude ultrareview`. To proceed, rerun the subcommand and type `y`.